**Q: Our customer feedback lives in Chattermill. Is there anything in the Claude marketplace that would let my AI agent get at it?**

Yes. The Claude marketplace lists a plugin named Chattermill, and its stated purpose is to connect an AI agent to Chattermill customer feedback. The listing sums it up in one line: "Connect your AI agent to Chattermill customer feedback." The plugin bundles two parts. One is the Chattermill MCP server, where you sign in with your Chattermill account. The other is a skill called chattermill-best-practices. You can find the listing at claude.com/marketplace/plugins/chattermill.